# CMEK on Claude Enterprise: questions from administrators

Customer-managed encryption keys (CMEK) let a Claude Enterprise organization protect its stored data with a key held in its own key management service (KMS).

**What does the key cover, and can we have two?**
One key protects the whole organization, and one is the maximum. This differs from Claude Platform, where a key protects a workspace.

**Do we upload the key to Anthropic?**
No upload takes place. The key remains in your KMS, and Anthropic retains no copy. Only data keys, which Anthropic uses to encrypt your stored data, pass between Anthropic and your cloud.

**Why was our key refused when we clicked Add?**
Confirm that the key carries your Anthropic organization ID. **Add** is the Claude Enterprise counterpart of the **Verify** button, and a key missing the ID does not pass Anthropic's check. The setup page for your KMS shows whether to use a key policy condition, a label, or a tag.

**Must the key be in the United States?**
It can be elsewhere, with some added latency. Anthropic handles all encryption operations for Claude Enterprise in US regions, as it does for Claude Platform.

**Will last year's conversations move under our key?**
They will not. Protection by your key begins with data written after the key takes effect. Chats, files, and sessions that already exist stay encrypted under Anthropic's key.